**Q: With the default setup for an `anthropics/commerce-agents` merchant agent, the operator can type "approved" in chat and the change goes through, right?**

Not by default. `/scaffold-commerce-agent` defaults to `require_host_approval=True`, and under that setting `apply_change` succeeds only for a change that the approval surface marked approved, whatever is typed in chat. The approval surface is a portal button, a console prompt, a review queue, or none yet, and it becomes `MerchantAgentConfig.approval_surface`.

Chat approval counts only with `False`. A per-change approval in chat is then the approval, and only the model enforces it. The command's advice is to choose `False` after running the evals on the model you ship. Claude is told to explain both settings and let you choose.